An orchestra licenses a program-notes writing tool and holds its own bucket for Claude safety data. Its only IT person spots a new safety item that needs an answer, two days before leaving on tour for a fortnight. He asks the tool's developer whether it can wait until he returns.

The item is a Safety Case under Enterprise Frontier Safeguards (EFS) on Claude Platform, and its response period lasts 7 days, which is shorter than the tour. A customer with its own bucket that needs more time tells the platform company, in this case the maker of the program-notes tool. The request has to come before the 7-day period ends, so he should raise it now, ahead of the trip.

More time doesn't shift the duty to answer. The developer can't respond for the orchestra, which still replies with its own response file.